A marketing manager at a company on a Claude Team plan has mapped a campaign on a shared board with Claude. She wants an illustrator from an outside agency to join, but the illustrator isn't part of her organization.

Claude Whiteboards, currently in beta, allows this. To bring people onto a board, she opens it and clicks "Share." People outside her organization can join if she invites them by email.

One setting matters first. On Team and Enterprise plans, "Email invitations outside your organization" needs to be on in Organization settings > Artifacts. If it is off, that setting has to be turned on before the illustrator can be invited. Claude Whiteboards is also offered on Pro, Max, and Ultra plans; the setting requirement is stated for Team and Enterprise.